One of a yoga studio's payment accounts won't load on the day the manager wants the books closed. She knows roughly what usually comes through it and asks whether Claude could fill in a typical figure.

The month-end-prep skill in Anthropic's Small Business plugin rules that out. Its instruction to Claude reads: "Never invent a number." A source that is unavailable is named as unavailable, and the close packet, the month-end document passed on to accountants and lenders, says so. The rule stays the same however many systems are connected.

The skill's example of such a line is:

```
Not available: Stripe — auth expired Jul 24. Stripe activity is not included
in this close.
```

Shopify payouts are treated similarly. If the payout read fails, the payout-to-bank reconciliation uses a payout report that the owner exports or is listed as not reconciled this month, and Claude is told to say which.